At a marketing agency of forty people, about ten copywriters lean on Claude all day while everyone else opens it now and then. Marcus, who runs operations, worries that helping the heavy users means moving the whole company up a level.

A Claude Team plan doesn't force one seat type on everybody. The plan has a total seat allocation, and that allocation can mix the two types, for example 30 Standard seats and 10 Premium seats. Premium includes everything in Standard plus higher usage limits.

Marcus can put the ten power users who need more capacity on Premium and leave the other thirty on Standard. Within the allocation, users can be assigned and reassigned between seat types as needs change, which Admins and above do in Organization settings > Members.